# A two-phase timeline for a mixed Python, Ruby and shell stack on the Claude API

Consider a company with three callers of Claude. A Ruby web app uses the `anthropic` gem against the Claude API, a shell script posts to `https://api.anthropic.com/v1/messages` with cURL, and a Python pipeline calls a model numbered 4.6 on Amazon Bedrock. The goal is API version `2026-10-21` everywhere, and it takes two phases.

## Phase one: Ruby and shell

The Ruby app changes API version by changing gem version. An Anthropic SDK sends the API version that was current when its major version came out, and for Ruby the first release on `2026-10-21` is 2.0.0. Python's `anthropic` package, the Go SDK and the `ant` CLI share that number.

The shell script has no SDK, so a header makes the choice. Its header lines become:

```bash
-H "x-api-key: $ANTHROPIC_API_KEY" \
-H "anthropic-version: 2026-10-21" \
-H "content-type: application/json" \
```

The Python pipeline is left untouched. Bedrock makes `2026-10-21` available only for Claude 4.7 and later models, so calls to models numbered 4.6 or lower keep today's API version. For an SDK user that means keeping today's SDK version. Had the pipeline set the API version itself, it would keep sending its current value.

## Phase two: Python on Bedrock

The order is fixed:

1. Switch the pipeline's Bedrock calls to a Claude 4.7 or later model.
2. Upgrade the Python `anthropic` package to 2.0.0.

In both phases, each version switch is released with its code fixes for the breaking changes, after a test against `2026-10-21`.